**My Bedrock app gets a mix of questions, some needing the current time and some trivial. Do I have to sort them up front and send only certain ones down a tool path?**

No sorting is needed. One loop driven by the stop reason covers both kinds with Claude on Amazon Bedrock. Suppose your Python function `run_conversation` offers Claude a datetime tool, runs tools while the stop reason is `"tool_use"`, and exits otherwise:

```python
messages = []
add_user_message(messages, "What time is it?")
run_conversation(messages)

messages = []
add_user_message(messages, "What is 1+1?")
run_conversation(messages)
```

The time question leads to a call to the datetime tool, and the math question gets a direct reply with no tool call. `add_user_message` is your helper for appending to the history, and the loop code is identical in both runs.